A solo lawyer returns from two weeks away and cannot remember which client files are open or which one she was last working in. She uses the commercial-legal plugin from Anthropic's GitHub repository anthropics/claude-for-legal, whose matter-workspace skill keeps each client engagement, called a matter, in its own folder. One command gives her the overview:

```
/commercial-legal:matter-workspace list
```

The skill enumerates `matters/*/matter.md` and takes each matter's status from the file's front-matter or its first few lines. It prints a table with six columns: Slug, Client, Matter type, Status, Opened and Active. The slug is the matter's short lowercase, hyphenated name. An asterisk (`*`) marks the matter that is currently active. If any closed matters exist in `_archived/*`, they appear under a separate "Archived" heading, apart from the open ones.